A prospect signs up for your Claude-based product, and the eligibility check for Enterprise Frontier Safeguards (EFS) comes back negative. Where the offering is classified as promptable, that result rules out EFS for this customer, but it doesn't rule out the customer. You may go ahead and serve them on different terms, namely standard data retention and human review.